**What can I combine with the memory tool when conversations get very long?**

*Memory files persist fine between sessions, but the conversation itself still swells with old tool output.*

Two Claude features pair with the memory tool for long-running conversations, and they differ in where they act and what they touch. Context editing works on the client and clears specific tool results. Compaction works on the server: as the conversation approaches the context window limit, it automatically summarizes the whole conversation. One removes selected items, and the other condenses everything into a summary. Either can run alongside the memory tool, which stores information in files under `/memories`, outside the context window, and lets Claude read it back on demand.